**Q: New to evals here. When a case in my Claude API eval hits my overall time limit, I give it a score of 0 since it didn't answer. Is that fair?**

Don't score it. When the per-case wall-clock ceiling (the hard limit on total time for one case) fires, write the attempt to `errors.jsonl` with the failure class timeout. That file is a sidecar kept next to `results.jsonl` for attempts that never produced a scorable output.

A zero would blame the model for something that may belong to the plumbing, such as a hung streaming connection, and it would contaminate your headline number. Placing the attempt in `results.jsonl` also occupies the `(case, rep)` slot for that case and repetition, which blocks a resumed run from filling it.